The dashboard for a museum's exhibit-text agent shows the messages that the curators' web app sent to a Managed Agents session, then a long blank stretch while the agent worked. The developer suspects a misconfigured exporter.

Nothing is broken. He enabled OpenTelemetry tracing only in the Anthropic SDK, and SDK tracing covers the client side: the requests that his code sends and, in the Python, TypeScript, and Go SDKs, the tools run by the session tool runner or by the environment worker of a self-hosted sandbox. The session itself and the agent's work in it, such as model requests and the tools that the API runs, are covered by OpenTelemetry API tracing.

Setting up API tracing as well fills the gap. Afterward a request can look duplicated, because its SDK span and API span share a name. The span kind or `service.name` distinguishes them.